**In claude.ai, which role issues the token that MCP tunnel setup asks for, and does it get cleaned up afterward?**

An Owner issues it, meaning someone with the Owner or Primary Owner role in Claude Enterprise. They go to **Organization settings > Tunnels**, open the tunnel's page, and create the token under **Setup tokens**. Setup uses it for work such as adding its certificate authority (CA) to the tunnel.

Cleanup is a manual step. When setup passes, ask an Owner to revoke each setup token you obtained for this install, skipping any that are already revoked. A Helm install also needs its `tunnel-setup` Secret deleted.

If yours is a research preview tunnel (its page shows a **Beta** badge or **Beta token**, or has no **Connect tokens** section), this applies only on release 3.0.0 or later.